After updating Claude Code, Lena notices that her team's slash command, which runs a few shell lines written inline with `!`, is approved differently while she works in auto mode. Those inline commands now go by her permission rules.

This was a deliberate change in Claude Code 2.1.271, released on September 14, 2026. In auto mode, the inline `!` shell commands of a skill or slash command started following default-mode permission rules instead of the classifier, the component that reviews actions in auto mode. A command that no rule decides runs as a reviewed tool call.

To control what happens to a particular inline command, Lena writes a permission rule that decides it. Any inline command she leaves uncovered is still reviewed, because it runs as a tool call rather than going unchecked.